"Answer the question that was asked" is a writing rule in the drafting reference of the grant-rfp-writer skill, part of Anthropic's Small Business plugin. The reference identifies the single most common scoring failure in grant and proposal responses as a well-written section that answers an adjacent question. Its remedy is a step that comes after drafting: re-read the requirement and check the draft against it literally.